A museum's exhibit-guide app moved from Claude Fable 5 to Claude Fable 5.1 with the same prompts. Editors like the wording of the new descriptions, but they report that some look like walls of text on a phone screen.

Both observations match how Claude Fable 5.1 writes. Its text has few stock phrases and little unexplained jargon. In some cases, though, its prose is denser than Claude Fable 5's: the sentences run longer and paragraph breaks come less often.

A prompt instruction helps. It should define mannered prose, the anti-pattern of using metaphor and flourish where a direct statement would do. A user message is the preferred place for it, and the system prompt is the alternative. The short form also tends to work:

```text
Please remove all mannered prose.
```